**Our on-call folks waste ages clicking through CI runs. Is there an Anthropic example of an agent that triages this?**

Yes, the Claude Cookbook notebook "The observability agent" (September 12, 2025) builds one. It combines the Python Claude Agent SDK, using `claude-opus-5-5`, with the official GitHub MCP (Model Context Protocol) server to analyze a repository's CI health. The example targets facebook/react. Its prompt asks the agent to examine recent runs of the 'CI' workflow and report:

1. Current status and what triggered the run (push, PR, schedule).
2. If failing, the specific failing jobs or tests and their severity.
3. If passing, concerning patterns such as long duration or flaky history.
4. Recommended actions ranked critical, high, medium or low.

The requested output is a concise operational summary for an on-call engineer. Running it requires Docker and a GitHub token.